A build engineer at a mobile game studio has a setup script that creates an agent and captures its ID in a shell variable. The step has started failing, and he wants the HTTP traffic saved to a log file. He redirected standard output, but the trace kept appearing on screen.

The `ant` CLI, the command-line client for the Claude API, writes its `--debug` output to standard error (stderr). The stream to redirect is therefore stderr, which the shell addresses as `2>`:

```bash
AGENT_ID=$(ant --debug beta:agents create \
  --name "My Agent" \
  --model '{id: claude-opus-5-6}' \
  --transform id --raw-output 2> debug.log)
```

Here `--transform id --raw-output` prints the new agent's ID without JSON quotes for the variable, while the HTTP request and response, headers and body included, land in `debug.log`. Agents are a beta resource, hence the `beta:` prefix.